A research librarian reviewing a Claude add-on before her department installs it finds a mix of text documents and structured data files. She wants to know which kind of file belongs where, and where the full specifications are kept.

The create-cowork-plugin skill in Anthropic's knowledge-work-plugins repository summarizes the components of a Claude Cowork plugin by location and format. Three types are Markdown with YAML frontmatter, a block of metadata at the top of the file: skills at `skills/*/SKILL.md`, agents at `agents/*.md`, and legacy commands at `commands/*.md`. Two types are JSON: MCP servers in `.mcp.json` and hooks in `hooks/hooks.json`.

With that list she can sort the folder quickly, since a Markdown file under `agents/` defines an agent and the JSON file under `hooks/` defines hooks. For more than the summary, the skill keeps detailed schemas for each component type in `references/component-schemas.md`.